On her Mac, a Go developer finds that a command-line program written in Go cannot verify TLS certificates when it runs in the sandbox behind her traffic-inspecting proxy. Go programs verify certificates through the macOS Security framework, and for that they need the system service `com.apple.trustd.agent`. Anthropic Sandbox Runtime (srt) offers the macOS option `enableWeakerNetworkIsolation`, which re-enables access to that service. The option carries a risk, since it opens a potential data exfiltration vector through the trustd service. It should be enabled only when Go TLS verification is required, for example when using `httpProxyPort` with a MITM (man-in-the-middle) proxy and a custom CA (certificate authority). Her setup matches that example, whereas a sandbox with no such need should leave the option off.